Anders, a workspace administrator, estimates how many app connections are live by counting approvals and subtracting withdrawals. A colleague says one vendor's app was disconnected weeks ago, yet his tally still counts it.

His method leans on `platform_oauth_connection_revoked` in the Claude Compliance API activity feed (`GET /v1/compliance/activities`). That activity type records that an OAuth connection, meaning the consent given to an OAuth app, was revoked, so the app can no longer get new tokens through it.

The catch is that not every revocation is recorded. A revocation made by the app, or by the organization that registered the app, is recorded, if at all, only in that organization. If the vendor ended the connection, Anders's feed would not show it. A `platform_oauth_connection_granted` record with no matching revocation does not prove that the connection is still active.